**Anthropic says it needs "valid legal process" before giving user information to a government. What counts?**

The two examples Anthropic gives are a subpoena and a warrant, each validly issued. They illustrate the kind of legal process that Anthropic requires before it discloses information about a customer or end user in response to a government request, and they are offered as examples rather than as a complete list. Anthropic also evaluates each request to ensure that it is legally valid. The legal-process requirement gives way when Anthropic believes an emergency may result in imminent physical harm or death and that disclosure without delay may avert it.